A site reliability engineer wrote a slow query that links every conversation-summarizing record back to its parent, just to learn which Office app and operating system it came from.

The join is unnecessary. In Office agents telemetry sent to a custom OpenTelemetry collector (for Claude Enterprise organizations and Amazon Bedrock, Google Vertex AI or gateway deployments), the `agent.compaction` span marks each automatic summarization of a conversation. It duplicates several attributes from the root `agent.query` span so that compaction events can be queried independently: `agent.surface`, `agent.vendor`, `session.id`, `office.platform`, `office.version`, `user.email` and `user.bucket`.

She can therefore group compaction spans directly by `agent.surface` or `office.platform`. One exception applies: `user.email` and `user.bucket` are present only when the user signs in with a Claude account. On Bedrock, Vertex AI and gateway deployments they are omitted from the span entirely.